A partner named Ilse wants to ask a general question about her firm's own standard positions, and she does not want any single client's file shaping the answer. She has matter workspaces enabled in the privacy-legal plugin from Anthropic's claude-for-legal repository, and one client matter is currently active. Detaching from it takes one command:

```
/privacy-legal:matter-workspace none
```

The `none` subcommand edits the practice-level CLAUDE.md, the file that holds the practice profile, and sets its `Active matter:` line to `none — practice-level context only`. It confirms the change with her. Because that line is the single source of truth for which matter is active, the plugin then works at practice level only. Nothing is archived by this command; when Ilse wants a client matter back, `/privacy-legal:matter-workspace switch <slug>` sets it as active again.